Reaching insights sooner and not missing anything were the two gains that Charlie Flanagan attributed to large groups of AI agents analyzing new data and information constantly. The scale he cited was over 300 agents, a number that some teams at his firm were already running. Flanagan is Chief AI Officer of Balyasny Asset Management (BAM), a global, multi-strategy investment firm. His account appeared in an interview with Anthropic dated September 17, 2026, in answer to a question about what was next on the firm's AI roadmap.